**Q: We're about to set a default installation setting on our company's plugin marketplace through the Claude API. My understanding is that it only touches the Plugins in there today, so we'd have to redo it whenever someone adds a new one. Is that right?**

No, Plugins added later are covered too. The Update Plugin Marketplace endpoint sets the default installation setting of one of the organization's own plugin marketplaces:

```
POST /v1/organizations/plugin_marketplaces/{marketplace_id}
```

Every Plugin in that marketplace without a setting of its own gets the default as its organization-wide setting, and that includes Plugins that arrive afterward. Two conditions apply. The default reaches Plugins that have no setting of their own, and the endpoint is for the organization's own marketplaces.